A chief operating officer at an asset manager has to decide which AI tools go to which groups. Her firm has developers, portfolio managers, operations staff and research analysts, and she wants to know whether one tool covers them all.

Anthropic's guide "The AI investment firm" addresses this in Chapter 16, "The Claude stack on the buy side." It says that different teams or groups within a firm work with different Claude products. Everyone who writes code uses Claude Code. Investment and operations staff use the Claude app and Claude for Microsoft 365. Research uses Claude Enterprise with financial-data connectors. For the agents that the firm builds itself, the product is the Claude Agent SDK (software development kit). She can sort her headcount into those four groups and assign each group its product.